**A scheduled job that usually sends no request**

Suppose a job runs every few minutes for each customer linked through Claude Platform Linked billing (OAuth is a beta service). While the access token has more than 600 seconds left, no refresh is needed, and the job simply receives the stored token and its Unix-seconds expiry as a tuple. Inside that margin, it gets a refreshed token. Run the job more often than every 10 minutes so that a call always lands in the margin. Anthropic's Python sample names the function `refresh_connection()` and the margin `REFRESH_MARGIN_SECONDS`; the keyword `force=True` skips the margin check.

```python
access_token, expires_at = refresh_connection(connection_id)
access_token, expires_at = refresh_connection(connection_id, force=True)
```